**Is there a separate price list for this feature?**

*Can't find a line item for programmatic tool calling. Also, which tokens show up in my usage?*

It has no pricing of its own: programmatic tool calling on the Claude API is priced the same as code execution, so the code execution pricing is what applies. The feature runs on that tool (version `code_execution_20260120` or later), with Claude writing code that calls your tools from inside the container.

On tokens, the results that your tools return to programmatic calls don't count toward input/output token usage. What counts is the final code execution result and Claude's response. If a log tool returns thousands of lines and the script prints only the last 10 errors, the printed result counts and the raw log text doesn't.